**Q: Deleting a telemetry destination with a Console Admin API key, exception enabled. Possible?**

No. In the Claude Admin API, a Console Admin API key can't add, change, or delete an OpenTelemetry destination, and it can't change which workspaces a destination covers. **Allow API keys to perform sensitive actions** doesn't alter this, because the key isn't tied to a user or service account. These requests under `/v1/organizations` are affected:

```
POST   /telemetry_destinations
POST   /telemetry_destinations/{destination_id}
DELETE /telemetry_destinations/{destination_id}
POST   /telemetry_destinations/{destination_id}/workspaces/{workspace_id}
DELETE /telemetry_destinations/{destination_id}/workspaces/{workspace_id}
```

An access token with the `org:admin` scope is the credential to use. When a tool accepts only an API key, a personal key or service account key scoped to the organization is the alternative.